**Q: Is there sample wording I can adapt for SAE reporting, and does it say how long to follow an event?**

There is. Section 8.3.6 of the FDA clinical protocol template in Anthropic's clinical-trial-protocol skill offers two alternative example texts to customize as needed: Example 1 for a drug or biologic protocol and Example 2 for a device protocol. The drug or biologic example says that all serious adverse events (SAEs) "will be followed until satisfactory resolution or until the site investigator deems the event to be chronic or the participant is stable." It adds that the Data Coordinating Center (DCC) or study sponsor may request other supporting documentation of the event, which should be provided as soon as possible.